**SEP-2149: amending an MCP group charter**

SEP-2149, the Final Model Context Protocol (MCP) governance proposal created 2025-01-15, defines a two-part rule for charter amendments. A charter is the document that records a group's mission, scope, leadership and work. Changing it requires a proposal from the group's Lead or Facilitator, or from a Core Maintainer, and then approval by Core Maintainers. The rule is identical for Working Groups and Interest Groups. The SEP is preserved as a historical record and leaves out anything changed after finalization.